The instructors at a fitness studio keep forgetting to press record on live classes, so the owner asks a contractor to make the Windows app handle both ends automatically. The Zoom plugin's Windows Video SDK cloud recording example does this with two overrides in its delegate, the class derived from `IZoomVideoSDKDelegate` that receives session callbacks:

```cpp
void onSessionJoin() override {
    if (m_recordingManager->CanStartRecording()) {
        m_recordingManager->StartRecording();
    }
}

void onSessionLeave() override {
    if (m_recordingManager->IsRecording()) {
        m_recordingManager->StopRecording();
    }
}
```

Here `m_recordingManager` points to `RecordingManager`, the example's wrapper around the SDK's recording helper. Both calls are guarded. On joining, recording begins only if `CanStartRecording()` succeeds. On leaving, `StopRecording()` runs only if `IsRecording()` is true, so no stop request is made when nothing is being recorded.